**`filter[]` on Get Chat Project Usage**

`filter[]` scopes the results of the Claude API's beta Get Chat Project Usage endpoint, which requires a Claude Enterprise plan and the `read:analytics` scope. Each value is written as `dimension:value`. The supported dimensions are `project_id`, `rbac_group_id` and `user_id`, and any other dimension returns 400. Repeating the parameter within one dimension means OR, while repeating it across dimensions means AND. A request can hold at most 100 entries.

```
GET /v1/organizations/analytics/apps/chat/projects?filter[]=rbac_group_id:{id}
```